**Adding a registry with registry-browser**

`registry-browser`, in the Legal Builder Hub plugin of anthropics/claude-for-legal, handles a user's URL for a registry (a collection of community legal skills) that is not yet on the watchlist. It tells Claude to:

1. Fetch the URL and validate that it is a skills repo, meaning it has `skills/` or `.claude-plugin/`.
2. Show what is in it.
3. On the user's confirmation, add it to the watched registries in `~/.claude/plugins/config/claude-for-legal/legal-builder-hub/CLAUDE.md`.